# Incident review: a successful API call that proved nothing

**Context.** A Claude Console organization with its IP allowlist on moved its servers from `198.51.100.0/24` to `203.0.113.0/24`. The team edited the list through the Claude Admin API (`/v1/organizations/ip_allowlist`, beta header `anthropic-beta: admin-ip-allowlist-2026-10-22`).

**Timeline**

- 10:00: An engineer added the new range and kept the old one.
- 10:01: A `GET` from the new range succeeded, so the team moved traffic at once. Applications began receiving 403 responses.
- 10:04: A colleague at home tried to read the list and got 403 `ip_not_in_allowed_range`, because that address was unlisted. A call from a Claude sandbox with restricted network access got 403 `sandbox_egress_restricted`, which is fixed by sending the request from outside the sandbox.
- 10:40: A cleanup job on an old host tried to delete the old range and received 400 `ip_allowlist_would_lock_out`, with its own address in `current_ip`.

**Findings**

The allowlist endpoints follow a change within seconds, so the 10:01 call said nothing about application traffic. The correct order is to add the new range, wait about 15 minutes, confirm that the apps and traffic work from it, move the traffic, and remove the old range from an address that stays listed. An `ip_not_in_allowed_range` error just after a range is added calls for trying again later.

While the allowlist is on, a write must cover the caller's address. An empty list fails with 400 `ip_allowlist_cannot_remove_last_range` unless the allowlist is first turned off in settings.

Nobody had checked the fallback. `enforcement.admin_access.type` was `listed_addresses_only`, so admins could open the settings page only from listed addresses. With `any_address`, they can open it from anywhere if the page is available to the organization, which needs testing from outside the list. A write credential can also repair the list from a listed address. Anthropic support is the last resort.